The Compliance API covers more than the Activity Feed when the customer is a Claude Enterprise organization. It then also exposes:

- the directory of users, roles, and groups across every linked organization
- the effective settings in force for each organization
- the underlying chats, files, and projects in claude.ai organizations
- sessions in Cowork, Claude Code, Claude Science, Claude for Microsoft 365, the Claude add-ins for Google Docs, Google Sheets, and Google Slides, Claude in Chrome, Claude Tag, and the new projects experience